**Estimating the work for `anthropic` Python SDK 0.x to 1.x. Should the ticket include a Pydantic v2 migration or any other environment surprises?**

Leave Pydantic out of the estimate. SDK 1.x continues to support both Pydantic v1 and v2, so the upgrade forces no migration.

The environment work is a short list:

1. Python 3.10 or later is required.
2. The `anthropic` requirement moves to 1.x, for example `anthropic>=1,<2`, and the lockfile is regenerated.
3. `httpx-aiohttp` is removed if it was pinned only for `DefaultAioHttpClient()`.
4. `httpx2>=2.0` is declared if your code imports `httpx2`, the fork of `httpx` that 1.x uses, and `httpx` stays only if something besides the SDK needs it.

Nothing else about the environment changes. Call-site edits in your code are a separate part of the ticket.